**Two agents, two ways to keep advice short**

Both agents below use the beta advisor tool (`advisor_20260301`) on the Claude Messages API, where an executor model asks a stronger advisor model for guidance.

**Agent A: an interactive assistant with a latency target.** It needs a guaranteed bound on each consult, so it uses the hard ceiling, `max_tokens` on the tool definition. Its developers start at the recommended 2048. In Anthropic's hard reasoning benchmark (n = 40 per configuration), that value brought mean advisor output from about 4,200–5,900 tokens down to about 630–840, roughly 7x, with near-zero truncation and no detectable quality loss. The 1024 minimum cut output about 10x, to about 370–480 tokens, but truncated around 10 percent of calls. Accuracy differences were within noise at that sample size, so they validate on their own traffic.

If a consult does reach the ceiling, the API adds `[Advisor output truncated at max_tokens=2048.]` to the advice text, so the executor receives the notice in its context. A client whose advisor returns plaintext `advisor_result` content sees the marker too. Without `max_tokens` on the tool, no marker appears.

**Agent B: an overnight refactoring job.** Its developers want shorter advice but never a cut in the middle of a thought, so they use the soft approach, a line in the user message, which was the most effective placement Anthropic tested:

```text
(Advisor: please keep your guidance under 80 words. I need a focused starting point, not a comprehensive plan.)
```

Their framework prefixes it once and keeps it there. Since the advisor can exceed the stated number, they set it near 80 percent of their real ceiling.

An agent can also apply both methods together.